Tool calls listed in a Claude Managed Agents session's event history fall into three groups for a client that has just reconnected. Some already have a result, some appear in the client's own record as started, and the rest are still unanswered. The client must not start calls from the first two groups, and it should answer the remaining ones. Telling the second group apart requires the client to track which calls it began. Sessions that use async tools have their own reconnection guidance.